**Q: I'm booking a meeting before we complete Enterprise Frontier Safeguards setup on Claude Platform. What do we need to agree on?**

Put three decisions on the agenda for Enterprise Frontier Safeguards (EFS, in beta):

1. **Whether to accept the terms.** EFS and Enterprise Data Controls need them. The data retention exemption for Covered Models, the models that require data retention, does not.
2. **How each organization is used.** The options are internal use and customer use, and the answer should reflect real use, going by the definitions in the EFS setup guide.
3. **Which organizations to link or create.** EFS is unavailable to an organization until it's linked to your company in the Verification Portal.

Settle these first, since you can't undo some of them yourself, such as linking an organization or selecting **Customer use**.